The plugins page in claude.ai **Organization settings**, at https://claude.ai/admin-settings/skills?tab=inventory, is where the required status of a plugin synced from claude.ai to Claude Code is changed. An Owner of the claude.ai organization makes that change. While the plugin is marked required, Claude Code refuses to disable it from `claude plugin disable` or from the `/plugin` **Installed** tab, so the step to take is to ask an Owner.